**Forum thread: my sandbox script rotates credentials and delegates tasks**

**Question.** I use Claude Managed Agents (beta). A script in my `limited` cloud sandbox makes three kinds of Claude API call that are on my list to move. It fetches a summary that the agent uses right away, it hands subtasks to a second agent, and it replaces a vault credential by deleting the old one and saving a new one. Can one mechanism cover all three?

**Answer.** Treat them separately, because the purpose of a call determines its replacement.

The summary is needed during the session, so expose it as a custom tool. Your application runs the tool and checks its input, and the tool should stay narrow.

The handoff may suit multiagent orchestration, provided two things hold. Both agents must be able to run in the session's organization (the one that runs the session), and it must be safe for them to share one sandbox, including its files and vault credentials. If either test fails, pick another route, such as a custom tool or calls from your own servers.

The rotation is the risky part. Calls that save vault credentials belong on your machine, in CI or on your servers. Don't archive or delete a vault or a vault credential from the sandbox in order to replace it. Once that call goes through, the old credential can never be used again, and the call that saves the new one can still fail.

**Follow-up.** What about a self-hosted worker, and leftover calls?

**Answer.** Run the worker on your own infrastructure. Calls that match none of these categories go to your machine, CI or servers.